"Retired," as a status in Claude model pricing, marks a model that may still be available on other cloud platforms. Claude Opus 4.1 is retired except on Claude Models on Google Cloud (Google managed) and Bedrock. Claude Opus 4 and Claude Sonnet 4 are retired except on Claude Models on Google Cloud (Google managed). Claude Sonnet 4.5 is retired except on Amazon Bedrock (bedrock-runtime).